Walden Yan, co-founder and CPO of Cognition, told Anthropic that much of software engineering is maintenance and fixing bugs, not building new software. For that reason, he said, freeing up engineers' time by having Devin, Cognition's AI software engineer, automatically start responding to bugs would be massively helpful. Yan added that Cognition was seeing the new Claude models, whose versions he didn't name, getting quite good at using third-party MCPs to look at logs and incidents.